For people who write code in PyCharm, IntelliJ or another IDE from JetBrains, the way to use Claude Code without leaving that environment is the JetBrains extension. With it, a terminal session, shared selections and a diff viewer are available inside the IDE. Its local sessions use the same settings, `CLAUDE.md` and `.mcp.json` files that the Claude Code CLI and Desktop read.